**Finding what colleagues already concluded**

Nadia inherits a feature review from a colleague who has moved to another team. She suspects earlier analysis exists and does not want to start blind.

Before writing a new Privacy Impact Assessment (PIA), the `pia-generation` skill in the privacy-legal plugin of Anthropic's anthropics/claude-for-legal repository scans the outputs folder for prior work on the same feature, processing activity or counterparty. The folder's path is under `## Outputs` in the plugin's CLAUDE.md. It looks for three kinds of output:

- `use-case-triage` results, whose risk rating, mandatory conditions and called-out concerns are the PIA's entry point
- earlier `pia-generation` outputs for the same or an overlapping activity
- `dpa-review` outputs for vendors in scope, which inform the analysis of subprocessor, cross-border and retention risk

Any prior output that is found gets cited in the new PIA.